**Adding Claude to meetings on an Enterprise plan**

For note taking, artifact creation, and task delegation in meetings, an Enterprise member on a custom role can add Claude to the meeting when one of their roles grants the beta capability "Claude Meetings (beta)." Meetings attended by external guests are handled by a second, separate capability. A sales team that wants Claude in calls with people from outside the organization should look for "Meetings with external guests" in its custom role.